Some of the work of answering questions about a large document can be done before any question arrives: the text is divided into smaller chunks during preprocessing. Later, at question time, the application looks for the chunks that best relate to what the user asked and builds its Claude API prompt from those alone, leaving the others out. Chunking first and selecting at question time are the two stages of Retrieval Augmented Generation (RAG).